**Claude Code started saying one of my rules "has a wildcard before the rest of the command." What sets that off?**

Claude Code raises that warning for a `Bash` allow rule, a permission rule that approves shell commands without a prompt, when a `*` sits ahead of a later word that decides which command actually runs. `Bash(git * main)` and `Bash(git -C * status *)` are both examples: in each, a wildcard comes first and a word such as `main` or `status` follows it.

The check covers your settings files, managed settings, and values passed through the `--allowedTools` or `--settings` flags, so the rule could be in any of those places. The warning arrived in v2.1.246; earlier versions accepted these rules silently.